How sensitive a legal matter is should inform how Claude is deployed for it, in Anthropic's view. An organization whose policy keeps data inside its own cloud environment can reach Claude via Google Cloud Vertex AI or AWS Bedrock, an arrangement called in-tenancy deployment. Data location and the contracting party change, though the move alone does not disable safety monitoring. An API customer that wants something other than standard 30-day retention can consider Zero Data Retention, or ZDR, provided the endpoint and model are eligible. A practice's own counsel decides whether either configuration meets its obligations.